**Decision Guide: What to Write About an Option That Lost**

The trade-study-report skill in Claude for Manufacturing has the decision memo give a reason for every option that is not the recommendation. A reviewer scanning the memo should be able to see why each one lost without working it out again from the comparison table. Three questions sort the cases.

**Did the option violate a hard requirement?** If so, it is disqualified, and the memo names the constraint. It must not sit in the scored ranking. The skill warns that a disqualified option left there can score well enough on everything else to top the weighted total, so that a reviewer skimming the result takes a design that legally cannot ship for the winner.

**Did it fail to win under any plausible weighting?** A weighting is the set of weights given to the criteria. If no plausible one puts the option first, the memo says so, drawing on the sensitivity analysis.

**Did it win under some weightings but not the stated one?** In that case the memo names where it does win, so that a reviewer who weights the criteria differently can see that the option was not ignored.

The sensitivity analysis also feeds a section that every memo includes, the sensitivity finding. Following the skill's `sensitivity-analysis.md` reference, it reports the result as stable, or as fragile along with the weighting at which it flips.

Silence about an option is never one of the choices. According to the skill, an option that vanishes from the memo with no stated reason invites the review to re-litigate a question that has already been answered.